# Upgrading an MCP tunnel managed with Kustomize or `kubectl apply`

Teams that deploy a Claude Enterprise MCP tunnel with `kubectl apply`, Kustomize or Argo CD use the Helm instructions wherever their own tool has none. The Helm defaults carry over too: commands use `values.yaml` and the name `mcp-tunnel`, and an install with another name puts that name in its place throughout, unless a step says otherwise.

Before any command, find out whether the tunnel dates from the research preview in claude.ai. Its page in **Organization settings > Tunnels** gives this away with a **Beta** badge, a **Beta token**, or the absence of a **Connect tokens** section. Such a tunnel goes through the research-preview upgrade checks first. When the page has neither that section nor a banner, the organization doesn't have access to MCP tunnels, so request access from the account team and check the page again afterward.

This check carries extra weight for teams that apply rendered manifests. Chart 3 must never go over a research preview install of chart 2, and neither Argo CD nor applied `helm template` output stops it from replacing that install. Confirm which version the named install runs before proceeding.

For an install that qualifies for the ordinary upgrade, verify the release and then render the chart from the directory containing `values.yaml`:

```bash
helm template mcp-tunnel \
  oci://us-docker.pkg.dev/anthropic-public-registry/charts/tunnel:<chart-version>@<chart-digest> \
  -n mcp-tunnel \
  -f values.yaml > rendered.yaml
```

Fill the placeholders with the chart version and digest that passed verification, and review the images in `rendered.yaml` before applying anything.